`<code>` and `</code>` tags mark the boundary between code and prose in the Claude Cookbook recipe "Using Haiku as a sub-agent" (published March 13, 2024). The prompt sent to Claude Opus 5.5 asks for an answer about Apple's net sales and includes this instruction:

```text
Also, please generate Python code using the matplotlib library to accompany your response. Enclose the code within <code> tags.
```

The recipe's Python code then searches the returned string, `response`, for both markers:

```python
start_tag = "<code>"
end_tag = "</code>"
start_index = response.find(start_tag)
end_index = response.find(end_tag)
```

The text between the two tags is treated as the matplotlib code.